**Q: How does `k12-lesson-plan-creation` stop the handout from saying one thing and the plan another?**

Its output contract, in Anthropic's repository anthropics/k12-teacher-skills, requires that anything appearing in more than one document be worded once and reused identically, so the documents cannot drift apart. That covers a problem, a source, the exit ticket, vocabulary, look-fors and the numbers of a context. The student pages must carry exactly the tasks the lesson plan describes, with the same count, the same numbers and contexts, and the same reading level and cognitive load. The exit ticket is named specifically: the version students see is word for word the one in the plan and on the observation template, the teacher's page for noting what each student did.